**There's a RUNBOOK.md in the Zoom plugin's Meeting SDK Web folder. Do I have to read it for the skill to work?**

No. The Meeting SDK Web 5-Minute Preflight Runbook describes itself as a recommended operational convention, not a required skill file. The entrypoint for the skill is `SKILL.md`. The runbook belongs to the partner-built Zoom plugin for Claude in the anthropics/knowledge-work-plugins GitHub repository, at `partner-built/zoom-plugin/skills/meeting-sdk/web/RUNBOOK.md`. Its purpose is narrow: you run through it before deep debugging of a Zoom Meeting SDK Web integration, as a short preflight pass over things like credentials, lifecycle order and event handling.